Three messages reach Kwame, a new support agent, in one morning. One person wants marketing emails stopped, another wants a misspelled surname fixed, and a third wants a file of their data for another service. He isn't sure they are the same kind of request.

They aren't. Step 1 of the dsar-response skill in Anthropic's privacy-legal plugin (claude-for-legal repository) identifies the right being invoked. Its common categories are access (a copy of the data plus information about processing), deletion/erasure (subject to exemptions), portability (data in machine-readable format), correction/rectification, objection (stopping a particular processing, often marketing), restriction (pausing processing pending a dispute), and regime-specific opt-outs of sale/share or automated decision-making. Kwame's messages fit objection, correction and portability. The classification matters because the skill has Claude research the applicable law for each invoked right.